Which settings describe the reviewer, and which describe today's review? A drone-mapping startup's developer has one jumbled config dictionary and needs to sort it.

Claude Managed Agents divides it across two Python calls. The agent, which is reusable and versioned, takes `name`, `model`, `system` and `tools`. The session takes the `agent` reference, `environment_id`, `async_tools`, `title` and `resources`.

```python
agent = client.beta.agents.create(
    name="Code Reviewer",
    model="claude-opus-5-6",
    system="You are a senior code reviewer.",
    tools=tools,
)

session = client.beta.sessions.create(
    agent={"type": "agent", "id": agent.id, "version": agent.version},
    environment_id=environment.id,
    async_tools={"type": "enabled"},
    title="Code review session",
    resources=resources,
)
```

Here `tools` is the list of tool entries, such as the built-in toolset and a custom tool, and `resources` is a list that can hold a `github_repository` entry. The agent must exist before any session. It is created once during setup, and its stored ID is reused; `agents.create` stays out of the request path.